**Members can't find an organization plugin, or still see the old version**

For a plugin update that hasn't shown up on Claude's Team or Enterprise plan, timing is the first thing to consider. Changes apply on a member's next session or plugin refresh, while Claude Code picks them up at its next start. A plugin that is missing entirely points to settings instead. Either Cowork or Skills may be turned off for the organization, and both are required, or the plugin's installation preference may be set to "Not available."